**First result vs. late result**

*Async tools, Messages API: what counts as a "late" result? Is there a time threshold?*

No clock is involved, since the terms depend on position in the conversation. A tool call's first result is the `tool_result` block in the `user` message immediately following the call. Every subsequent result for that same call is a late result.

Take a `run_tests` call with the ID `toolu_01`. The block "Started job 12. The tests are still running.", sent right after the call with `status: "running"`, is the first result. The block "227 passed, 1 failed: test_login", sent for `toolu_01` in a later `user` message, is a late result.

Claude Opus 4.8 and newer models support async tools. On an older model, a request containing a late result returns a 400 error.